A solo lawyer represents musicians and small fashion labels. She never touches patents and does not want to sit through setup questions about them, yet she works in two fields and worries about being forced to pick one.

The IP Counsel Plugin in Anthropic's claude-for-legal repository deals with both concerns through what it calls practice area mix. Early in setup it asks which IP areas the user actually works in: trademark, patent, copyright, trade secret, open source, or all. Questions for areas she does not practice are skipped, so choosing trademark and copyright removes the patent questions. The configuration can hold multiple areas in parallel, so both of hers stay in place. Later, when she pastes in material and it is not obvious which area it belongs to, the skill she is using asks which area applies.